`rollercoaster_guidelines` is a Python string in the Claude Cookbook recipe "Building a moderation filter with Claude" (published March 3, 2024). It adapts the prompt-based filter, which runs on `claude-haiku-5-5`, to a rollercoaster enthusiast forum where posts should stay on topic. Unrelated content sits in the BLOCK category next to abuse and spam.

```python
rollercoaster_guidelines = """BLOCK CATEGORY:
- Content that is not related to rollercoasters, theme parks, or the amusement industry
- Explicit violence, hate speech, or illegal activities
- Spam, advertisements, or self-promotion
ALLOW CATEGORY:
- Discussions about rollercoaster designs, ride experiences, and park reviews
- Sharing news, rumors, or updates about new rollercoaster projects
- Respectful debates about the best rollercoasters, parks, or ride manufacturers
- Some mild profanity or crude language, as long as it is not directed at individuals
"""
```